# Questions and Answers: Skills, Dreams and Tunnels in the Claude API Beta

**Which endpoints manage a skill?**
There are four: Create Skill (POST `/v1/skills`), List Skills (GET `/v1/skills`), Get Skill (GET `/v1/skills/{skill_id}`) and Delete Skill (DELETE `/v1/skills/{skill_id}`).

**How are the versions of a skill handled?**
They are nested under the skill's path. POST `/v1/skills/{skill_id}/versions` creates a version, and GET on the same path lists the versions. One version is addressed as `/v1/skills/{skill_id}/versions/{version}`, where GET reads it and DELETE removes it.

**In what form is a skill version's content downloaded?**
GET `/v1/skills/{skill_id}/versions/{version}/content` returns it as a zip archive.

**What does POST `/v1/dreams` return?**
It returns a dream to poll for the result. The call starts an asynchronous job that draws on past sessions to produce a reorganized version of a memory store.

**Where can a dream's progress be checked?**
Get a Dream (GET `/v1/dreams/{dream_id}`) shows the dream's status, output memory store and token usage. List Dreams (GET `/v1/dreams`) covers the dreams in the workspace and orders them newest first.

**What does creating a tunnel require?**
Create Tunnel (POST `/v1/tunnels`) belongs to the Tunnels API, which requires the `anthropic-beta: mcp-tunnels-2026-06-22` header. Because this API is in research preview, it may change without a deprecation period.

**What happens to the Admin API endpoints at `/v1/organizations/tunnels`?**
The Tunnels API supersedes them, and they remain available during a migration window.